**Keeping Claude Code's published pages on brand**

To make the artifacts that Claude Code publishes on claude.ai match your product, write down your colors, fonts, and spacing in a place Claude can reach. CLAUDE.md is one such place, and a theme file in the repository is another. No specific heading or layout is required, so lines like these under a "## Design system" heading are enough:

```markdown
- Colors: primary #1a4d8f, accent #f59e0b
- Typography: Inter for body, JetBrains Mono for code
- Spacing: 8px scale, 6px border radius
```

Named, reusable values of this kind are called design tokens. Artifacts require a Pro, Max, Ultra, Team, or Enterprise plan.